**Three platforms, ZDR eligibility and one restriction**

Whether a team builds on the Claude API, on Claude Platform on AWS, or on Claude Models on Google Cloud (Anthropic managed), it can have a faster Claude model consult a more intelligent one during generation, in beta in each case. The consulted model's output travels back in the API response, after which nothing remains stored on the server. The feature, named the advisor tool, is eligible for ZDR (zero data retention), although Covered Models are subject to restrictions.